**`inference_data_privacy.transcripts_storage`** is the Claude Admin API workspace field that sends Transcripts and Safety Cases to your Amazon S3 bucket under Enterprise Frontier Safeguards (EFS, in beta). It corresponds to **Safety Case and Transcript storage** in the Claude Console. Set it to type `external` with the same ID as `safeguards_storage`. One request can set both fields, and a failed check on either one stops the whole request. In the Python SDK:

```python
import anthropic

client = anthropic.Anthropic()

workspace = client.beta.organization.workspaces.update(
    "wrkspc_01JwQvzr7rXLA5AGx3HKfFUJ",
    inference_data_privacy={
        "safeguards_storage": {
            "type": "external",
            "external_storage_id": "estrg_01SDCCSbTxrXDpWc1phhtcfK",
        },
        "transcripts_storage": {
            "type": "external",
            "external_storage_id": "estrg_01SDCCSbTxrXDpWc1phhtcfK",
        },
        "human_review": {"type": "disabled"},
    },
    betas=["efs-2026-10-01"],
)
```